Swapping `claude-opus-5-6` for `claude-sonnet-4-6` in the `model` field of an OpenAI SDK request does not require checking whether the feature is offered for the second model. The Claude API accepts any Claude model on this path, although individual request fields such as `temperature` and `thinking` follow different rules by model. The availability listing names the Messages API, shows Available as the status and covers all models. The feature is OpenAI SDK compatibility, a layer meant mainly for evaluation.